The p99 latency of a Claude API workload describes its slowest tasks, and bounding it is the job of limits, retries and hedges. Levers such as effort, model selection, trimming input tokens and turning thinking off shorten the typical task and its p90 (the 90th-percentile time), yet none of them bounds p99. Choosing among limits, retries and hedges depends on why the slow tasks are slow, so that cause has to be identified before a lever is picked.